**Overriding config for an individual browser tool**

Config overrides for browser tools in the Claude Messages API are defined tool by tool, with a separate object type for each of the tools named here. The `screenshot` tool's overrides are described by `BrowserScreenshotConfig`. For `right_click` the matching object is `BrowserRightClickConfig`, and for `read_page`, the tool that returns a page's accessibility tree, it is `BrowserReadPageConfig`.

```
BrowserScreenshotConfig object
  `screenshot`'s config overrides.
```